# Design note: why an MCP tool result is translated before Claude sees it

**Problem.** Model Context Protocol (MCP) servers and the Anthropic Messages API both describe content as typed blocks, but they use different blocks. An MCP client therefore cannot forward a tool's output unchanged and has to convert it first.

**Approach.** The TypeScript version of the MCP "Build an MCP client" tutorial (TypeScript MCP SDK 2.0.0 or higher) isolates the conversion in one function, placed above the `MCPClient` class:

```typescript
function toolResultContent(
  result: CallToolResult,
): Array<Anthropic.TextBlockParam | Anthropic.ImageBlockParam>
```

The return type states the constraint: whatever the server sends leaves this function as text blocks or image blocks.

**Text has two origins.** An MCP `text` block is passed on directly, and a `resource` block that contains text is reduced to that text.

```typescript
if (block.type === "text") {
  content.push({ type: "text", text: block.text });
} else if (block.type === "resource" && "text" in block.resource) {
  content.push({ type: "text", text: block.resource.text });
}
```

**Unsupported kinds leave a trace.** Audio, or any other block that cannot be handed to the model, is replaced with a marker built from `` `[unsupported result type: ${block.type}]` ``. Dropping the block would hide it, whereas the placeholder lets the model know that something was there.

**Structured data is a fallback.** A result may carry `structuredContent`, data that the application can use directly. It is serialized for Claude when the result holds no non-empty text block:

```typescript
if (
  result.structuredContent !== undefined &&
  !result.content.some((block) => block.type === "text" && block.text !== "")
) {
  content.push({
    type: "text",
    text: JSON.stringify(result.structuredContent),
  });
}
```

When the server already supplied non-empty text, the JSON copy is not added.